Daily time savings for one seller and compounding benefits for a full team are two levels of value that Anthropic distinguishes in sales. The first comes when an individual rep passes call preparation to Claude. The second arrives once the entire team has adopted it. Anthropic draws this contrast in its article of September 15, 2026, "Building an AI-native revenue organization."